Lena manages a mobile development team. She learns that a couple of her developers, tired of clicking approve, switched their Claude coding sessions into the mode that bypasses permissions. She would rather take that option away than police it.

Her team uses Code, the Claude Code interface embedded in Claude Desktop on third-party (3P), where permission modes are among the limits an administrator chooses for sessions. Two controls apply. The `disableBypassPermissionsMode` key removes bypass permissions mode from Code sessions. Separately, the administrator can configure Auto mode, another permission mode. Lena asks IT to set `disableBypassPermissionsMode` where the team's devices get their Claude Desktop on 3P configuration, and to decide on the Auto mode configuration in the same change. When the app starts a Code session, it translates its configuration keys into the equivalent Claude Code settings and passes them to the session.